**Q: Can a `max_tokens: 0` cache-refresh request get rate limited on the Claude API? It asks for no output.**

Yes, it can be refused. These keep-alive requests re-read an unchanged prompt prefix every 4 minutes to keep a 5-minute prompt cache warm, and Anthropic saw rate-limit refusals when testing them on Claude Fable 5.1 with 45-minute pauses. Three sessions that sent each keep-alive request only once lost requests this way and were excluded from the mean.

The reported keep-alive cost, $0.71 per 5-issue session, is the mean of six further sessions that resent any refused keep-alive request within two seconds. To match the conditions behind that figure, build the same quick resend into your client.